It is nearly five o'clock, and an in-house lawyer reviewing a supplier's contract has found a term she cannot approve herself. She isn't sure whose call it is, and she would rather not send another vague "hey do you have a sec" message.

The escalation-flagger skill handles both parts of that problem. It belongs to the commercial-legal plugin, titled the Commercial Counsel Plugin, in Anthropic's GitHub repository anthropics/claude-for-legal. The skill reads the team's written escalation matrix, the table that says who may approve what and who decides beyond that. It matches her contract issue against the matrix, names the approver, and drafts the message asking for a decision. She describes the issue after `/commercial-legal:escalation-flagger` and gets back a named approver and a drafted request that she reviews and sends herself.